**Q: Client certs work for our managed MCP servers in Claude Desktop on 3P, so I expected the same for the server in our plugin and for our OAuth host. Neither gets one. Did I miss a setting?**

You're seeing the intended behavior. Claude Desktop presents a TLS client certificate to remote servers in `managedMcpServers` that require one, but it presents none to a server that only a plugin declares, or to an authorization server on another host.

For either endpoint, place a gateway or reverse proxy in front, and make sure it asks for no client certificate. The connection to the plugin's server should then be authenticated with headers or OAuth.